Token budgets, tool budgets and instructions about which tool to pick are things Ramp does not like to impose on engineers, who have had free access to all the tools. CTO Rahul Sengottuvelu called that access helpful when Boris Cherny asked on Office Hours how a company gets engineers to feel empowered to break down bottlenecks. Much of the credit, he said, goes to the culture of experimentation Ramp has built, where a project that fails to pan out is acceptable.